# How to run one Managed Agents session at a different effort level

Claude Managed Agents stores the model configuration on the agent, a reusable object that sessions reference by ID. A session can override the `model` for itself at creation, leaving the stored agent untouched. These steps change the effort level for a single session.

**1. Start from the agent's setting.** Suppose the agent was created with `model` as an object, which is how an agent gets an effort level:

```json
{"id": "claude-opus-5-6", "effort": "high"}
```

**2. Write a complete `model` object for the override.** The override does not merge with the agent's object; it takes its place entirely. Put the level you want inside it:

```json
{"id": "claude-opus-5-6", "effort": "low"}
```

The object spelling works too: `"effort": {"type": "low"}`. The level strings are `low`, `medium`, `high`, `xhigh` and `max`.

**3. Do not count on inheritance.** An override of `{"id": "claude-opus-5-6"}` drops the agent's `high`, and the session runs at the default effort level of `claude-opus-5-6`. If the session should stay at `high`, state `high` again in the override.

**4. Repeat the geography pin if the agent has one.** The `inference_geo` key, which fixes the geography serving model requests, is part of the same object. Leaving it out of the override clears the agent's pin for that session, while including it applies the value you give.

**5. Handle a 400.** The request fails with a 400 error when the override names an effort level that its model does not support. Choose a level that the model supports and create the session again.